**Where to find guidance on 720p and 1080p in Zoom Web SDKs**

A developer who wants 720p or 1080p video from a Zoom Web SDK needs to know which conditions control the resolution. Two skills are named for this work, zoom-meeting-sdk (Web) and zoom-video-sdk (Web). The document that names them and covers the topic is the HD Video Resolution use-case guide, part of the partner-built Zoom plugin for Claude. That plugin sits in the `partner-built/zoom-plugin` directory of Anthropic's knowledge-work-plugins repository on GitHub.